A paralegal supporting a retailer's employment counsel is asked to make sure the leave deadline review happens every week, even during busy stretches. She hopes the AI tool can simply be told once to run itself on Mondays.

It can't do that alone. The `leave-tracker` skill in the `employment-legal` plugin, part of Anthropic's anthropics/claude-for-legal repository, notes that Claude Code agents do not self-schedule. Its recommendation is to run the check weekly and to set a Monday-morning reminder to invoke it:

```
/employment-legal:leave-tracker
```

Automated scheduling requires a separate integration, such as a calendar reminder or a cron job (a task that a computer runs on a timetable). The paralegal can put a recurring Monday reminder on the attorney's calendar, or ask IT about setting up such an integration.